The manufacturer's own documents about a drug or device have a place in a trial protocol's reference list. Claude cites the Investigator's Brochure or the Instructions for Use along with its version and date, adds the technical specifications for a device, and marks an entry TBD where needed. These 2-5 citations make up the intervention documentation category of protocol Section 11 in the clinical-trial-protocol skill, part of Anthropic's anthropics/healthcare repository on GitHub.